**Re-opened sessions with no work on a Claude Code self-hosted runner**

On a Claude Code self-hosted runner, a session can be opened again and yet have nothing to run. Version 2.1.337 (December 4, 2026) let the runner release such a session earlier, at the point set by the `--release-idle-session-min` flag, whenever that point is the sooner one. Operators who want to know how many sessions of this kind exist can read the metric named `ready_idle_sessions`.